**Building an admin page that shows all our Claude Managed Agents environments, with a detail view and a "new" button. Which endpoints back those, and how do I page through a long list?**

Three endpoints cover it. An environment is the reusable container configuration that a session references through `environment_id`.

| Screen | Method | Path |
| --- | --- | --- |
| Table of environments | `GET` | `/v1/environments` |
| Detail view | `GET` | `/v1/environments/{id}` |
| "New" button | `POST` | `/v1/environments` |

The list call is paginated, and its two pagination parameters are `limit` and `page`. Creating and listing share one path and differ only in the HTTP method, while fetching a single environment appends its ID. Managed Agents is in beta under `managed-agents-2026-04-01`.